**Pasted my AWS keys in. How do I know they took?** *Trying to get to Claude on Amazon Bedrock, total beginner.*

Ask the AWS CLI to verify them:

```bash
aws sts get-caller-identity
```

This command checks that your AWS credentials are working, and it is the third and final step of the AWS CLI setup for calling Claude on Bedrock's `bedrock-runtime` endpoint. The two steps ahead of it are installing AWS CLI `2.13.23` or newer and configuring credentials, either with the AWS configure command or from **Command line or programmatic access** in the AWS dashboard. If the check fails, revisit the credentials step before you move on to installing an SDK.